**Q: I assumed Runway Agent was a side feature for power users, and that most people still prompt individual models directly. Is that right?**

No. Anthropic's customer story on Runway reports that Runway Agent is now where new users land and where most creation on Runway happens. Runway Agent is the product that pairs Claude's reasoning with skills written by Runway's in-house Technical Artists, directing 60+ media models from one conversation. Runway launched it in June to make high-quality media available to anyone, including people who lack expertise in choosing and prompting media models. It has since become both the starting point for newcomers and the place where most work on the platform gets made.